S3 Inventory's daily reports depend on Amazon S3 itself having a permission on the bucket's encryption key. Anyone replacing the KMS key of an Amazon S3 bucket used as customer-owned storage in Claude Platform's Enterprise Frontier Safeguards beta, with self-built IAM roles, has to carry that permission over to the new key's policy. Mirror what the setup file's key policy does: allow Amazon S3 to call `kms:GenerateDataKey`.